Support staff at a hotel booking site say that their assistant started answering differently sometime last week. Nobody kept a changelog, so the developer needs to see how many times its configuration changed and when.

The assistant is an agent in Claude Managed Agents (beta), a persistent object holding a model, system prompt and tools. Each update that changes an agent creates a new version, and those versions can be listed. The Java SDK call is `client.beta().agents().versions().list(...)`, which takes the agent ID. Calling `.autoPager()` on the result lets a `for` loop go through all versions:

```java
for (var version : client.beta().agents().versions().list(agent.id()).autoPager()) {
    System.out.println("Version " + version.version() + ": " + version.updatedAt());
}
```

Every item exposes `version.version()` and `version.updatedAt()`. The developer can compare the printed update times with the dates of the staff's reports.